Take three Go services that call tools through the Claude API. The first simply answers questions with a weather tool, so the SDK's tool runner (beta, and the recommended option) suits it. The second wants custom logging and conditional execution of tools, which are reasons to write the loop by hand, as is human approval of a call. The third uses async tools and has no choice, because the runner doesn't support them. The second and third services both end up with a manual loop.